**We reviewed a contract with an auto-renewal, but nobody logged it in the renewal tracker yet. What happens when Claude writes the business summary?**

The stakeholder-summary skill in the commercial-legal plugin of Anthropic's claude-for-legal repository gives Claude two choices when it finds no `renewal-tracker` output for the contract. It can run the `renewal-tracker` skill first and write the summary afterward. Or it can write the summary with no claim of a tracker entry and add the action item "Add to renewal tracker — not yet done."

The skill's reasoning is that a false claim of a tracker entry does more harm than leaving the reassurance out: "The stakeholder then trusts the reminder that will never fire."